To control whether a new Claude Managed Agents session has async tools, a developer sets one field in the session-creation request. The name to type depends on the language. C# and Go code uses `AsyncTools`, Java and PHP code uses `asyncTools`, and the field in the API's JSON is `async_tools`. Because Managed Agents is a beta feature, its beta header `managed-agents-2026-04-01` applies.